A cell biologist has a question that her team's stored results could answer, but she has never learned to write database code. Getting the answer any other way would eat her afternoon.

SQL Assistant, one of Benchling's Claude-powered AI assistants, is built for this gap. SQL is the language used to query databases, and the assistant lets scientists generate database queries and dashboards using plain English instead. She would describe what she wants to know in ordinary words, and the assistant would produce the query or dashboard. Anthropic's case study on Benchling, the R&D platform for biotech, says this especially helps teams with limited technical expertise reach insights buried in their data. The case study reported that SQL Assistant speeds up answering scientific questions from hours to seconds.